Each month, an operations coordinator at a chain of garden centers receives an Excel file with a dozen tabs, each laid out a little differently by a different store manager. She needs a report that leadership trusts, and it has to use the terms as her own team defines them.

Prophecy lists two capabilities of Prophecy DataGPT, its Claude plugin, that fit this job. First, Prophecy says business teams can go from raw data to a trusted report in plain language, using their team's definitions. Second, it says DataGPT turns messy, multi-tab Excel workbooks into clean tables on the company's data platform.

By Prophecy's description, then, the coordinator's workbook would end up as clean tables on her company's platform. She would ask for the report in everyday words, and DataGPT would apply her team's definitions to produce it.